**Match the issuer first, then fetch keys**

A JWT arrives at your token endpoint claiming to come from Claude Managed Agents. Key retrieval waits until its `iss` matches one of the customer issuer URLs you have on record. After a match, three steps follow for this workload authorization grant (beta, by request):

1. Request `/.well-known/openid-configuration` under the issuer URL.
2. Compare the returned `issuer` value with that URL, which it must equal.
3. Download the key set from the address given in `jwks_uri`.